**Q: How much time and RAM did each task get when Anthropic ran Terminal-Bench 3 on Claude Managed Agents? Stock limits?**

More than stock. In the August 27 to 28, 2026 runs of this terminal-agent benchmark, each task got 2.5 times the benchmark's own time limit, from 75 minutes to 20 hours, with 5 hours for the median task. Memory was three times what each task specifies, from 6 GiB to 96 GiB.

Read the scores with care. They are version 3.0 raw pass rates over 148 attempts per model, and single runs swing by 5 to 11 points. They aren't comparable with the public Terminal-Bench leaderboard or with the Terminal-Bench 4.0 results in the Claude Opus 5.5 system card.